PocketSmith Complete Access, the Claude marketplace connector for the personal finance software PocketSmith, uses OAuth as the method by which Claude is authorized to reach a user's data. In practice the user signs in with PocketSmith at the moment of connecting. That grant is not permanent: PocketSmith's listing states that the user can revoke access at any time.